Customer-owned storage is a feature of Enterprise Frontier Safeguards (EFS), which Anthropic offers in beta. It keeps a workspace's Sealed Safety Data in a bucket that sits in the customer's own cloud account. Amazon S3 is one place such a bucket can live. The customer creates the bucket, connects it in the Claude Console, and confirms that Sealed Safety Data arrives in it.